Students using a campus housing app complain that the sublease summaries run long and read like a law exam. The developer considers adding a second service that rewrites the output in simpler words.

No extra service is needed, because the style is set in the prompt. Claude Opus 5.6 (`claude-opus-5-6`), the recommended starting model for legal summaries, adapts to various summarization styles. Changing the prompt's details guides it along three lines: more or less verbose, more or less technical terminology, and a higher-level or lower-level summary.

For the housing app, the Python prompt could open like this, where `text` holds the agreement:

```python
prompt = f"""Summarize the following sublease agreement for a first-time renter.
Keep it brief and high-level, and avoid technical legal terminology.

Sublease agreement text:
{text}
"""
```

Reversing those instructions guides the model toward a detailed, technical version for housing staff.